The runner of a self-hosted environment needs to be able to reach your GitHub Enterprise Server (GHES) instance, your organization's self-managed GitHub, for a Claude Code session in that environment to clone a repository. When such a session can't clone, check the runner's connectivity to the instance. The repository picker and other hosted flows that happen before a session starts are a separate matter, with their own network requirements. GHES support is offered on Team and Enterprise plans.